**Q: So one `rescue` clause can cover the Anthropic Ruby SDK's own error family?**

Yes. Everything the SDK raises on its own behalf derives from `Anthropic::Errors::Error`, defined in `lib/anthropic/errors.rb`, so callers can rescue the family together:

```ruby
begin
  message = anthropic.messages.create(
    max_tokens: 1024,
    messages: [{role: "user", content: "Hello, Claude"}],
    model: Anthropic::Model::CLAUDE_OPUS_5_6
  )
rescue Anthropic::Errors::Error => e
  warn(e.message)
end
```

Some exceptions sit outside the family deliberately, and this clause won't catch them. Bad arguments or option combinations at public entry points raise `ArgumentError`, and a resource that a platform client can't offer raises `NotImplementedError`.